Needing a free slot for a new pilot participant, the developer of a farm-equipment maintenance assistant considers deleting an old name from the tester list. That deletion has consequences in Linked billing, the Claude Platform feature in beta on the Claude API that lets customers link organizations to an app and pay for requests billed to them.

Removing someone from the **Test users** list ends every connection to the app that the person approved. New requests billing those organizations typically stop within about 10 seconds and are refused with `user_profile_billing_not_authorized`. A request carrying an ended connection's access token can get `401 authentication_error` instead. While Anthropic reviews a change to a live app, the ended connections can include one to a customer's organization. The developer should find out which organizations the person linked before clicking **Remove**.